**The fourth expansion breaks the rules bot**

A board-game rules assistant loads the base rulebook and each expansion that a group owns, and its code marks every booklet for caching. Groups with up to three expansions are fine. Anyone with four gets a 400 error on the first question.

The base book plus four expansions makes five `cache_control` breakpoints, the markers that prompt caching uses. The assistant runs on message threads in the Claude Messages API (beta, header `message-threads-2026-08-12`), and a request that sets `thread` can have at most 4 of them. Past that limit, the API answers with these details:

```json
"details": {
  "error_code": "thread_unsupported_request",
  "unsupported": ["cache_control"]
}
```

Cap the markers at 4 however many booklets are loaded, then send the request again. The rejection came before the model ran, so it used no tokens.